**Walk me through signing Anthropic's standard BAA in the Claude Console. Which version are we agreeing to?**

Your enablement is bound to the exact version of the Business Associate Agreement (BAA) that you downloaded. The self-serve flow for HIPAA readiness on the Claude API goes like this:

1. Download the Business Associate Agreement and the HIPAA Implementation Guide. Each step becomes available only after you download the prior document.
2. Accept the agreement as an authorized legal representative of your organization.
3. Wait. HIPAA readiness controls can take up to an hour to apply after acceptance.

Read both documents before step 2, because enabling HIPAA readiness is permanent for the organization and no administrator can disable it.